**I'm new to the Zoom Video SDK and building for macOS. My understanding is that video and audio get started only after you've joined the session. Have I got the sequence right?**

You have, going by the macOS Session Join Pattern in the Zoom plugin (anthropics/knowledge-work-plugins). That Swift example runs five steps in order: fetch a video token, initialize the SDK, set the delegate, join the session, then start video and audio.

```swift
func joinSession(sessionName: String, userName: String) async throws {
  let token = try await tokenService.fetchVideoToken(sessionName: sessionName, userName: userName)

  try videoSDK.initialize(with: initParams)
  videoSDK.delegate = self

  try videoSDK.joinSession(
    sessionName: sessionName,
    userName: userName,
    token: token
  )

  try videoSDK.videoHelper.startVideo()
  try videoSDK.audioHelper.startAudio()
}
```

Media comes last, with video ahead of audio. The example's notes add that starting and stopping media should stay tied to session callbacks.